**`forceLoginOrgUUID` and API keys in Claude Code**

`forceLoginOrgUUID` is a managed setting that an admin adds to a computer so that Claude Code follows the organization's Enterprise Admin Console while the computer keeps its own managed settings. It blocks API credentials: on a computer that sets it, Claude Code doesn't start a session that has `ANTHROPIC_API_KEY`, `ANTHROPIC_AUTH_TOKEN`, or `apiKeyHelper`. When developers need any of those three, the admin uses `allowedAdminConsoleOrgUUIDs` to name the organization instead. That alternative requires Claude Code 2.1.336 or later.